A desktop publishing specialist opens a draft stock report and finds four straight pages of paragraphs, then six charts bunched together, then a page with one lonely graph. She needs a standard to lay it out against.

Task 5 of the initiating-coverage skill, in the anthropics/financial-services repository, sets one for Claude: 60-80% page density, text and visuals together on every page, and a chart every 200-300 words of text. Its model page alternates paragraphs of about 200 words with an embedded chart or table. Her draft shows all three layouts that the skill tells Claude to avoid: a full page with only one chart, multiple pages of pure text, and charts grouped at the end of sections. The intended result is a text-dense report with illustrating images throughout.